**Can someone walk me through what BM25 does between receiving a query and returning results?**

BM25 (Best Match 25), a lexical search algorithm popular in RAG systems, handles a query in four steps, as laid out in the Claude Academy course "Building with the Claude API":

1. **Tokenize the query.** The question is broken into individual terms.
2. **Count term frequency.** BM25 checks how often each term appears across all your documents.
3. **Weight terms by importance.** Less frequent terms receive higher importance scores.
4. **Find best matches.** Documents containing more instances of the higher-weighted terms are returned.

With the query "a INC-2023-Q4-011", the common word "a" ends up with little weight, and the rare incident ID drives the ranking.